Claude for Teachers appears in Anthropic's changelog on claude.com with three labels. Its product is listed as Claude, its feature as Plugins, and its account type as Individual. The entry that carries these labels announces that Claude for Teachers is free for verified US K-12 educators, who get premium Claude capabilities, teaching skills, and curricula mapped to standards in all 50 states.